The `SKILL.md` layout for an Agent Skill has two parts: YAML frontmatter between `---` lines, then a Markdown body. No Skill can go without this file.

```markdown
---
name: your-skill-name
description: Brief description of what this Skill does and when to use it
---

# Your Skill Name

## Instructions
[Clear, step-by-step guidance for Claude to follow]

## Examples
[Concrete examples of using this Skill]
```

Within the frontmatter, `name` and `description` are the required fields. Below it, `## Instructions` carries the steps Claude follows and `## Examples` shows concrete uses.